**Will sessions I start with my personal key be reported under me?**

*I launch Claude Managed Agents sessions from my laptop with a personal key, and sometimes from the Console. We read the usage report of the legacy Usage and Cost API. Where do I end up?*

Group the report by `account_id`, the field that holds the ID of the member who started the session. It covers two kinds of session in Managed Agents (beta): those started in the Claude Console, and those started with a personal key scoped to a single workspace.

Your Console sessions therefore appear under your member ID, and so do the laptop ones if your key has that single-workspace scope. Sessions started with a workspace key or by a deployment are reported under `service_account_id` instead.